**Troubleshooting: a Claude Tag Bundle change returns `400`**

This entry covers the Claude Tag API, a beta for Claude Enterprise organizations only. A Bundle holds instructions, repositories, plugins, credentials, and domain entries for Claude Tag. When a change fails with `400`, the error code shows whether the cause is the request, the Bundle, or the organization.

**`plugin_limit_exceeded`: the request is too large.** You added a plugin in a request with more than 200 distinct plugin IDs. Bring the list to 200 or fewer, including the new ID. If the Bundle already holds more than 200, sending that list back intact or trimmed doesn't trigger this error.

**`bundle_on_call`: the Bundle is the on-call one.** claude.ai attached it as part of an on-call setup. Listing and reading it through the API work, but editing its contents doesn't. Ask someone who can change Bundles in claude.ai.

**`cmek_not_ruled_out`: the organization can't add.** CMEK stands for customer-managed encryption key. The code appears on adding requests in two situations:

- The organization is approved for CMEK, or its setup is one in which Anthropic cannot rule out such a key. Requests that only remove are allowed.
- The organization actually uses CMEK. Requests that only remove can return `403`.

**`cmek_operation_unsupported`: the organization uses CMEK.** This is another of the three responses that such an organization gets when adding. The third isn't a `400`: it is `403` with `compliance_configuration_restricted`.

**Related symptom: a `403` without an `error_code`.** The restriction checks don't apply to reads, yet an organization that uses CMEK can receive this bare `403` on any request, a read included.

For the CMEK cases, your Anthropic account team can tell you what the organization can change.